Disconnecting and reconnecting GitHub in Claude settings does not bring back private repositories that are missing because their GitHub organization requires single sign-on (SSO). A fresh connection doesn't automatically authorize organizations of that kind. The user still has to open the Claude entry at github.com/settings/applications and click "Grant" under Organization access. Where the button reads "Request", a GitHub organization admin has to approve.